**Should my text editor handler receive just the `input` dict or the entire block? And where do I get the value for `tool_use_id`?**

Pass the entire `tool_use` block, and take the ID from it. In the Python SDK, the loop for Claude's text editor tool (`str_replace_based_edit_tool`, type `text_editor_20250728` for Claude 4 and later models) looks like this:

```python
for content in response.content:
    if content.type == "tool_use":
        result = handle_editor_tool(content)
        tool_result = {
            "type": "tool_result",
            "tool_use_id": content.id,
            "content": result,
        }
```

`response` comes from `client.messages.create`. `handle_editor_tool` is a function you write: it reads `command` and `path` from the block's `input` and performs the file operation. The block's `id` becomes the `tool_use_id` of the `tool_result`, and your handler's output becomes its `content`.